monitor-test-run is the skill in the Claude marketplace's Testing plugin that watches a test run in progress on Kobiton, a mobile testing platform, and narrates it to the user. At the outset it reads the organization's live-remediation flag. It then polls the run until every execution is terminal, and it surfaces the live-remediation URL for the user.